`"allowed_callers": ["direct"]` tells the Claude API to call the web search tool directly, which disables dynamic filtering (the code-based trimming of results) on `web_search_20260209` and later. For models that don't support programmatic tool calling, the setting is mandatory. Omit it with such a model and the API responds with a 400 error that instructs you to set it.

```json
{"type": "web_search_20260318", "name": "web_search", "allowed_callers": ["direct"]}
```